A graduate student asks Claude Code to untangle a numerical bug in her fluid simulation. She waits and gets this message:

```
The last attempt reached the limit while still thinking
```

She considers rewording the question or reinstalling the program. The fix for this message is to lower the effort level, the Claude Code setting for the effort that the model applies to a request. The message says that the attempt hit its limit while Claude was still in its thinking stage, and a lower effort level is the step Claude Code users take to recover from it. The message and its fix are the same in the Claude Code CLI, the Desktop app and cloud sessions, since each of them wraps the same CLI.